The cold-start check in the cold-start-interview skill (corporate-legal plugin, Anthropic's claude-for-legal repository) reads `~/.claude/plugins/config/claude-for-legal/corporate-legal/CLAUDE.md` and recognizes four states. If the file does not exist, the interview starts. If it contains `<!-- SETUP PAUSED AT: -->`, the user is offered a resume from that section. If it has `[PLACEHOLDER]` markers and no pause comment, the offer is to start fresh or resume where the placeholders begin. If it is fully populated, setup is skipped unless `--redo` or `--module [name]` is given.